**A customer opened the Claude approval page, closed the tab, and clicked our link button again after lunch. Can my back end send them to the same `request_uri`?**

No. In Linked billing (Claude Platform OAuth beta), the `request_uri` is the value that `auth.claude.com` returns for a pushed authorization request, and it has two limits: it works once, and it expires after 10 minutes. The one from before lunch is no longer usable.

Treat each click on the "Link your Claude organization" button as a new start. Send a new pushed authorization request to `https://auth.claude.com/v1/oauth/par`, take the `request_uri` from that response, and redirect the browser to `https://auth.claude.com/oauth/authorize` with it and your `client_id`.